**`COMPOSE_FILE` only has to list my extra files, since the main one is implied, right?**

Not for this setup. On a self-hosted Claude Managed Agents Docker Compose stack that uses extra Compose files, `COMPOSE_FILE` has to name every file. That includes `docker-compose.yml` itself and `docker-compose.override.yml` if you have one. For a stack with an egress file:

```bash
export COMPOSE_FILE=docker-compose.yml:docker-compose.egress.yml
```

Do this in the terminal where you run the Compose commands, before the restart that turns on the Files API (in preview on self-hosted servers). One related setting: if the stack runs under a custom project name, export that name as `COMPOSE_PROJECT_NAME` in the same terminal.